**What are system events actually good for?**

*I saw `system.message` in the list of events I can send to a Managed Agents session. My agent already has a prompt, so I can't picture a real use. Examples?*

Think of anything system-level that changes or only becomes known after the session begins. With Claude Managed Agents (beta), the usual cases fall into three groups. One is a persona change, such as moving the agent from a terse reviewer to a patient tutor. Another is revised constraints, such as limiting edits to a single directory from now on. The third is context you fetch at runtime, for example the user's current timezone. The content counts as privileged system-level context for that turn and later ones. All of this requires a primary model that supports the event.